A product manager at a publishing house is drafting a multi-agent design and has split it the way an org chart would: a researcher, a writer, an editor. She wonders whether job titles are the right basis for deciding how the agents should coordinate.

Anthropic argues for a different basis, context-centric decomposition, which divides work by what context each agent needs rather than by what type of work it does. The company made that argument in an earlier post, and its April 10, 2026 post "Multi-agent coordination patterns" says the principle applies to choosing a coordination pattern too. The reason is that the five patterns (generator-verifier, orchestrator-subagent, agent teams, message bus and shared state) differ in how they manage context boundaries and information flow. She would begin by working out what each agent needs to know, then select the pattern that manages those boundaries and that flow suitably.